An IT administrator at an architecture firm hears from an employee that Claude Sonnet 4.6 is gone from his personal account. She starts drafting a notice telling staff to stop relying on that model at work, where the firm uses Claude on a Team plan.

She can drop the notice. The December 2026 removal of Sonnet 4.6 applied to the Free, Pro, Max, and Ultra plans in Claude and to the Pro, Max, and Ultra plans in Claude Code. It did not affect Team or Enterprise plans, where Sonnet 4.6 is still available, and that includes Claude Code on those plans. Her employee's personal account and the firm's Team plan are simply treated differently by this change.